A veterinary clinic chain is adding a second assistant, one that drafts aftercare notes for pet owners. To save time, the developer plans to copy the model setting, `claude-opus-4-8`, from the appointment bot that the clinics already run.

Requests with that ID would work, since Claude Opus 4.8 remains available. It is a legacy model, though, and the Opus model that is current on Claude Platform is Claude Opus 5.6. Developers who use Claude Opus 4.8 should consider migrating to Claude Opus 5.6, so the newer model is the natural candidate for the aftercare assistant.

The appointment bot can keep running on Claude Opus 4.8 in the meantime. When the team is ready to move it, the Claude Opus 5.6 migration guide covers what changes when coming from Claude Opus 4.8.